# How to Start a Cloud Recording with the Zoom Video SDK on Windows

These steps follow the `RecordingManager` class from the Windows cloud recording example in the partner-built Zoom plugin, part of Anthropic's knowledge-work-plugins repository.

**Confirm the prerequisites.** The session must have cloud recording enabled, the Zoom account must be valid and have cloud recording quota, and the user must be the host or hold granted recording permission.

**Obtain the recording helper.** Recording is controlled through an `IZoomVideoSDKRecordingHelper`, which you get by calling `getRecordingHelper()` on your `IZoomVideoSDK` instance. The example tests the pointer for null before touching it.

**Ask whether recording can start.** `canStartRecording()` returns a `ZoomVideoSDKErrors` value, and so do `startCloudRecording()`, `stopCloudRecording()`, `pauseCloudRecording()` and `resumeCloudRecording()`. Compare the result with `ZoomVideoSDKErrors_Success`.

```cpp
bool RecordingManager::CanStartRecording() {
    m_recordingHelper = m_sdk->getRecordingHelper();
    if (!m_recordingHelper) {
        std::cout << "Recording helper not available" << std::endl;
        return false;
    }
    
    ZoomVideoSDKErrors err = m_recordingHelper->canStartRecording();
    if (err == ZoomVideoSDKErrors_Success) {
        return true;
    }
    
    std::cout << "Cannot start recording: " << err << std::endl;
    return false;
}
```

**Start only after the check passes.** `StartRecording()` runs `CanStartRecording()` first and reaches `startCloudRecording()` only when it succeeds. Because the check also stores the helper in `m_recordingHelper`, the pointer is ready by then.

```cpp
bool RecordingManager::StartRecording() {
    if (!CanStartRecording()) {
        return false;
    }
    
    ZoomVideoSDKErrors err = m_recordingHelper->startCloudRecording();
    if (err == ZoomVideoSDKErrors_Success) {
        std::cout << "Cloud recording started" << std::endl;
        return true;
    }
    
    std::cout << "Start recording failed: " << err << std::endl;
    return false;
}
```